The MCP Server Evaluation Guide of the mcp-builder skill, in Anthropic's anthropics/skills repository, specifies that an evaluation's output is an XML file. The root element is `<evaluation>`, and it contains `<qa_pair>` elements. Each QA pair consists of one `<question>` and one `<answer>`, as in this sample from the guide:

```xml
<evaluation>
   <qa_pair>
      <question>Find the project created in Q2 2024 with the highest number of completed tasks. What is the project name?</question>
      <answer>Website Redesign</answer>
   </qa_pair>
</evaluation>
```